**How can I confirm that our EFS application really reached Anthropic?**

Look for **In review** on the application's page in the Verification Portal. That status follows a successful Enterprise Frontier Safeguards (EFS, in beta) submission, and the same page shows when to expect a decision and anything you need to answer or try again. If submitting instead produced a message that your organization isn't eligible yet, the portal never sent the application, and no decision is coming. In a third case there is nothing to submit: a button such as **Set up organizations** or **Accept terms** in place of the application means your company is already eligible and can move to the Finish setup step.